Matching up data about a Claude Platform organization's default workspace across reports requires handling one mismatch. In the legacy Usage and Cost API, that workspace's `workspace_id` is `null`, whereas the Usage and Cost Analytics API files its usage and cost under a real `wrkspc_` identifier. To learn which identifier it is, read the `scope` field on a Developer API key scoped to the default workspace, or look at API responses for that workspace, which carry it in the `anthropic-workspace-id` header.